**Can I ask Claude Code questions about itself, or do I have to go look everything up?**

You can ask it right in the session. Claude Code takes questions about its own capabilities at the same prompt you use for coding tasks, for example:

```text
what can Claude Code do?
```

```text
how do I create custom skills in Claude Code?
```

```text
can Claude Code work with Docker?
```

There are two ways to get help without leaving Claude Code: type `/help`, which shows the available commands, or ask a "how do I" question in ordinary words, like the skills question above.